Required Disclosures is a list near the end of the equity research report template in Anthropic's initiating-coverage skill, which is part of the equity-research vertical plugin in the anthropics/financial-services repository. It names five items: analyst certification, important disclosures, company-specific disclosures, legal entity disclosures and other regulatory disclosures. The template places this list after Appendix D, on pages 35 and beyond of the report.